Who operates the service when an application calls Claude through Google Cloud's Agent Platform? For one of the two Claude offerings on Google Cloud, the operator is Google, which runs it within Agent Platform. That offering is named Claude Models on Google Cloud (Google managed). A developer can't make API calls to it without a Google Cloud project that is able to use Agent Platform, so project setup comes before any Anthropic SDK or cURL request.